**The financial-statements skill: purpose and scope**

Anthropic's knowledge-work-plugins repository on GitHub contains a finance plugin, primarily designed for Cowork, Anthropic's agentic desktop application, though it also works in Claude Code. One of its skills, financial-statements, is a set of instructions that directs Claude to generate financial statements: the income statement, the balance sheet and the cash flow statement. Each comes with a period-over-period comparison and a variance analysis, where a variance is the difference between a current figure and a prior-period or budget figure.

The skill's description names five situations it is meant for. A team may be preparing a monthly or quarterly P&L (profit and loss statement, another name for the income statement), closing the books and needing to flag material variances, comparing actuals to budget, building a financial summary for leadership review, or looking up GAAP (generally accepted accounting principles) presentation requirements and period-end adjustments.

The three statements do not receive equal treatment. The step-by-step workflow covers the income statement. Formats for the balance sheet and the cash flow statement, the GAAP presentation requirements (ASC 220/210/230) and common period-end adjustments are included as supporting reference material.

That workflow opens with three steps. Claude is told first to gather the financial data, then to generate the income statement, and then to perform variance analysis, calculating and flagging material variances for each line item.

The skill carries an explicit warning: "This command assists with financial statement workflows but does not provide financial advice. All statements should be reviewed by qualified financial professionals before use in reporting or filings."